**"Cost-plausible": the working definition**

"Cost-plausible" is a label that a screen assigns to Claude model tiers before a model × effort cost search runs. For each candidate tier, the screen projects what its low-effort cell would cost by applying that tier's token prices to a billing texture, the workload's profile of billed tokens, measured at matching low effort. The projection feeds the decision on whether the tier belongs in the grid. Both the verdict and the basis for reaching it are recorded in the pre-registration.